Whether a process passes through Claude Code's corporate launcher depends on whether Claude Code's binary starts it, not on whether it runs in the background. Agent teams illustrate this: a teammate session in a tmux or iTerm2 split pane is interactive, but it comes from Claude Code's own binary and so gets wrapped. Session processes started by Remote Control are wrapped too. Both cases need Claude Code v2.1.210 or later, two versions above the v2.1.208 minimum for the variable that names the launcher, `CLAUDE_CODE_PROCESS_WRAPPER`, which Windows ignores.